**A product that needs consistently terse output**

An interface with little room for text works best with short replies whatever the question. Claude Sonnet 5 does not hold to a fixed length, since it usually writes more for open-ended analysis and less for simple lookups. This behavior, calibration of length to complexity, can be adjusted through the prompt. One instruction that lowers verbosity reads: "Provide concise, focused responses. Skip non-essential context, and keep examples minimal."